**Can I get alerted when our customer-owned storage bucket breaks?**

*We point Claude Platform at our own bucket. If something goes wrong with it, I'd like to hear about it without checking by hand. Any notification for that?*

Organization webhooks, which are in beta, gained two event types for this on November 23, 2026. Anthropic runs a daily check on a bucket that you use as customer-owned storage. When the bucket fails that check, you get `external_storage.failed`. When it passes again, you get `external_storage.recovered`. The pair suits alerting: open an incident on the first event and close it on the second. Remember that the events follow a daily check when you plan response times.